Technical leadership across the whole Model Context Protocol (MCP) project, as opposed to stewardship of a single SDK, tool or docs area, comes with administrative rights on every repository. People reach this position when they are invited, and the invitation comes after sustained contribution in the Maintainer role. Those who hold it are called Core Maintainers.